Lead-triage, a skill in Anthropic's small-business plugin, includes a step for ambiguous triggers. When the user says only "pipeline" with no qualifier, the skill tells Claude not to score leads. Claude instead asks: "Quick pipeline overview (deal stages + total value) or prioritized call list?" It then routes the request according to the owner's answer.